**Q: Search and fetch only read things, so they belong in the harmless group with `grep`, right? (Claude Managed Agents)**

They don't. Claude Managed Agents (beta) has eight built-in tools, and five count as powerful: `bash`, `write`, `edit`, `web_fetch` and `web_search`. A URL that the agent fetches can carry data to the site it points to, and a search query can contain data that the agent handles. The three built-ins outside the powerful group are `read`, `glob` and `grep`, which read files in the sandbox.

The category extends past the built-ins. MCP tools and custom tools are powerful when they write or send data, and any tool that uses a credential is powerful. These are the tools to check when the agent reads text that outsiders can write.